**Passing a value to an MCP server**

Solveig, an operations analyst, has an MCP server configured in `claude_desktop_config.json` and uses it while working in the Code tab of Claude Desktop. The server needs an environment variable, and her first thought is to add it wherever she sets variables for her local Claude Code sessions.

Ordinary local-session variables go into a saved local environment, an entry in the environment selector that records where Claude runs. A variable for an MCP server from `claude_desktop_config.json` is handled differently: it belongs in that server's own `env` block. The steps run in this order:

1. Quit Claude Desktop.
2. Set the variable in that server's `env` block in `claude_desktop_config.json`.
3. Reopen Desktop.

Solveig quits the app before she edits, and she puts the variable under the specific server that needs it.